The home folder on a hospital IT administrator's test workstation is nearly full, while a second drive mounted at `/mnt/work` has plenty of room. She would like Anthropic's experimental Claude for Healthcare plugin to save its local data on the larger drive.

An environment variable does this. According to the plugin's conventions file, `plugins/healthcare/CLAUDE.md` in the anthropics/healthcare repository, `$CLAUDE_HEALTHCARE_DATA` overrides the parent directory, which by default is `~/.claude/data/healthcare`. She sets it to a folder on the second drive:

```
export CLAUDE_HEALTHCARE_DATA=/mnt/work/healthcare
```

The value should be the parent only, because each component appends its own name to it. A component's name is the name of the bundled MCP server, not of the skill. The server behind the contracts skill writes to `documents/`, so with her setting its data goes to `/mnt/work/healthcare/documents/`.